**Quick one: what TTL should I put on cached Claude resumption tokens? One value for all of them?**

You need two values. In the Resumable Messages beta on Claude Platform (header `resumption-2026-10-08`), a resumption token is what a later request sends to continue a stopped turn, and its lifetime depends on the kind:

| Token | Expires after |
|---|---|
| Resumption token | 24 hours |
| `available_on_other_model` token | 5 minutes |

The 24 hours count from the response that returned the token, so record the time of that response and not the time when you saved the token. A single 24-hour TTL would keep `available_on_other_model` tokens long after they have expired, so give them their own 5-minute limit and use them promptly.